**Q: Which setting switches Claude Desktop's Bedrock connection to OIDC sign-in? A sample macOS profile for Okta would help.**

Set `inferenceCredentialKind` to `external-idp`. In the in-app configuration window, choose **Identity provider sign-in (OIDC)** under **Credential kind**. This approach in Claude Desktop on 3P (third-party inference) requires Claude Desktop 2.7032.0 or later and a proxy in front of Amazon Bedrock that validates the tokens. An example `.mobileconfig` payload for Okta:

```xml
<key>inferenceProvider</key>
<string>bedrock</string>
<key>inferenceBedrockRegion</key>
<string>us-west-2</string>
<key>inferenceBedrockBaseUrl</key>
<string>https://bedrock-proxy.example.corp</string>
<key>inferenceCredentialKind</key>
<string>external-idp</string>
<key>inferenceIdpOidc</key>
<string>{"issuer":"https://YOUR_ORG.okta.com","clientId":"YOUR_CLIENT_ID","redirectPort":53180}</string>
<key>inferenceModels</key>
<string>["us.anthropic.claude-sonnet-5"]</string>
```

Replace the proxy URL, issuer and client ID with your own values.